A developer at a podcast hosting service changes several permitted network ranges at once: two removals and one addition. Fearing a half-applied change, she starts writing rollback code. Her test also fails because the ranges come back in a different order than she sent them.

An update through the Admin API's IP allowlist endpoint, `POST /v1/organizations/ip_allowlist` (beta, header `anthropic-beta: admin-ip-allowlist-2026-10-22`), saves all of its changes or none of them, so a request never leaves a partial save to clean up.

The order differs because the response holds the new list sorted as text. Sending `["198.51.100.0/24", "203.0.113.0/24", "2001:db8::/48"]` returns:

```json
"ip_ranges": ["198.51.100.0/24", "2001:db8::/48", "203.0.113.0/24"]
```

Her test should compare the ranges without regard to order. The response also carries the new `ip_ranges_version`, the string that identifies the list now stored.